A pull request for a gardening-advice app adds one line so that Claude Opus 5.5 finishes answers sooner on the Claude API. The reviewer wonders whether the quicker path is a separate service with different data retention terms.

The line turns on fast mode, which delivers up to 2.5x higher output tokens per second at premium pricing. It is the same Messages API endpoint, `/v1/messages`, with faster inference. Fast mode is eligible for zero data retention (ZDR), and ZDR applies regardless of the speed setting, so standard and fast requests are treated alike on this point. One condition remains: restrictions apply to Covered Models.

The change in the Python SDK is the `speed` argument:

```python
client = anthropic.Anthropic()

response = client.messages.create(
    model="claude-opus-5-5",
    max_tokens=1024,
    speed="fast",
    messages=[{"role": "user", "content": "When should I prune roses?"}],
)
```